**Can I forward the drift analysis from Claude for Financial Advisors straight to my client?**

The document is not written for that. The footer of the portfolio-rebalance-review drift-analysis template in Anthropic's Claude for Financial Advisors plugin marks it "For internal use" and instructs: "Run client-facing excerpts through /compliance before sharing." The same footer also records the scope of the pass in one of two sentences. One reads "Analysis only, per advisor request — model mapping, the draft rebalance plan and the rationale memo were not run this pass." The other reads "The model mapping and the rationale memo follow."